An on-call engineer at an insurance firm is paged at night: a claims-summarizing job that calls Claude is failing, and the dashboard says only "503". He wants to put something more exact in the incident ticket than a bare status number.

He should open the response body from the Claude API Messages endpoint (`POST /v1/messages`, beta Create a Message) and read `error.details.error_code`. Four listed codes come with HTTP status 503:

- `authorization_check_inconclusive`
- `authorization_check_unavailable`
- `cmek_key_unreachable`
- `storage_not_ready`

Because the four share one status, only the code in the body separates them. The endpoint can also return the general HTTP errors that apply to any API method.

If the job streams its responses, a 503 status appears only when the request is rejected before the stream starts. An error after that point travels inside the stream, with no status of its own.